Museum curators were promised that Claude could search the collection catalogue, yet after the developer added the connection in claude.ai, the tool list stayed empty.

For a connector that goes through an MCP tunnel in Claude Enterprise, the way to find where the request stops is to check each point on its path, in this order:

1. The tunnel client is connected. **Ready** on the tunnel's page doesn't show this.
2. The connector's organization lists the tunnel under **Tunnels**.
3. The tunnel has a certificate. Claude sends it no requests while its page shows **Needs certificate**.
4. The connector URL's subdomain matches a route in each install and, on Docker Compose, appears under `servers` in `config/tunnel-client.yaml`.
5. The connector URL includes the MCP server's path, such as `/mcp`.

The same sequence covers a connector that can't be added at all. Research preview tunnels need release 3.0.0 or later for these steps.